**Our company already has agreements with AWS and Google Cloud. Does using Claude Code in GitLab pipelines mean we have to go through the Claude API?**

No. The Claude API is one of three provider options for Claude Code GitLab CI/CD, which is currently in beta. For enterprise environments, you can run Claude Code entirely on your organization's own cloud infrastructure through Amazon Bedrock or Google Cloud's Agent Platform, and the developer experience is the same. On Amazon Bedrock, GitLab CI jobs assume an IAM role via OIDC. On Google Cloud's Agent Platform, jobs impersonate a service account through Workload Identity Federation. Both setups authenticate without stored keys.